Delete Skill on Claude Platform on AWS is a SigV4-signed `DELETE` request sent to a regional host:

```bash
curl https://aws-external-anthropic.$AWS_REGION.api.aws/v1/skills/$SKILL_ID \
    -X DELETE \
    -H 'anthropic-version: 2026-10-21' \
    --aws-sigv4 "aws:amz:$AWS_REGION:aws-external-anthropic" \
    --user "$AWS_ACCESS_KEY_ID:$AWS_SECRET_ACCESS_KEY" \
    -H "x-amz-security-token: $AWS_SESSION_TOKEN" \
    -H "anthropic-workspace-id: $ANTHROPIC_AWS_WORKSPACE_ID"
```

The `--aws-sigv4` option signs the request, and `--user` supplies the AWS access key ID and secret access key. The session token goes in `x-amz-security-token`, while `anthropic-workspace-id` carries the workspace ID.